**Finance wants October's Claude spend for each of our child organizations. What does that look like in Python?**

Use the cost endpoint of the Usage and Cost Analytics API (beta) with a `read:analytics` key created at the parent organization level, and group by `organization_id`. With the Anthropic Python SDK:

```python
client = anthropic.Anthropic()

rows = client.beta.organization.analytics.cost.list(
    starting_at="2026-10-01T00:00:00Z",
    ending_at="2026-11-01T00:00:00Z",
    group_by=["organization_id"],
    limit=100,
)

for row in rows:
    print(f"{row.group.organization_id}: {row.cost.amount} cents")
```

`row.group.organization_id` identifies the child organization, and `row.cost.amount` is its cost as a decimal string in cents, so `"41280.000000"` means $412.80. Since `ending_at` is exclusive, November 1 closes the range at the end of October. The SDK retrieves further pages as you iterate, which makes `limit=100` only the page size.